# Troubleshooting: Claude Code asks a Claude for Government user to trust a certificate or sign in again

These entries cover the Claude Code command-line tool connected to the Claude for Government gateway (early access).

**A fingerprint prompt appears on first connection.** This is expected once for each user on each device. Claude Code prints the first 16 characters of the SHA-256 fingerprint of the gateway's TLS certificate and asks for trust. The Anthropic representative supplies the expected value, which administrators publish at rollout and again at every certificate renewal. Colons and upper or lower case do not count in the comparison.

**The fingerprint differs from the one Anthropic provided.** Ask whether the network inspects TLS connections to the gateway. Users behind such inspection see the fingerprint of the certificate that the inspection presents for the gateway's host. Get that value from the team that runs the inspection and publish it as well.

**The fingerprint prompt came back.** Whenever the certificate a device sees changes, the user has to confirm the new fingerprint and sign in again.

**The sign-in ended and the certificate did not change.** Check these causes:

- The organization's Session idle timeout or Maximum session length was reached.
- Thirty days passed, which is the longest a sign-in lasts.
- The account was deactivated, or an administrator signed the user out.
- The user started a new Claude Code sign-in while six were already active, which ends the one closest to expiring.

When a sign-in ends, Claude Code asks the user to sign in again. The command is `/login` at the Claude Code prompt.